**`billing_policy` inside Message Batches**

The beta `billing_policy` parameter has a restriction in the Claude API's Message Batches: billing the customer behind a user profile is not currently supported there. In a batch, omit the field or send `"bill_to": "self"`. A batch request that sets `"bill_to": "user_profile"` gets an `errored` result with an `invalid_request_error`. Nobody is billed for that request, and the other requests in the batch run as usual.

```json
{
  "billing_policy": {"type": "billing_policy", "bill_to": "self"}
}
```